At a construction firm, the developer who maintains Claude's connection to the equipment-booking server has worked out that the old deployment has to go before the new one is built. The old deployment has an extra Docker Compose machine attached, and she isn't sure which piece to shut down first.

This is the early removal path in a certificate option change for an MCP tunnel in Claude Enterprise. It applies only when the second install needs a certificate authority (CA) that isn't on the tunnel yet, another install uses the tunnel's second CA, and only added hosts share the first install's CA.

She first removes any added hosts of the first install. Then she removes the first install, using its own name and directory. An Owner (Owner or Primary Owner) revokes its CA if nothing else uses it, because revoking a CA in use makes requests fail.